**Reading the `f to fix 2 of 3` hint in Claude Code**

`f to fix 2 of 3` is a hint in the footer of `/usage` for the fix shortcut, which needs Claude Code v2.1.305 or later. The first number, 2, is how many recommendation rows Claude Code acts on when you press `f`. The second, 3, is how many rows are shown. A hint lacking `of`, for example `f to fix both`, signals that every displayed row is acted on. Recommendation rows appear on Pro, Max, Ultra, Team, and Enterprise plans.